For work centered on channels, Claude has a set of tools whose names refer to search, stats, analytics, subscribers and similarity. Five begin with `vidiq_channel_`: `vidiq_channel_search`, `vidiq_channel_stats`, `vidiq_channel_videos`, `vidiq_channel_analytics` and `vidiq_channel_performance_trends`. Four more are `vidiq_similar_channels`, `vidiq_subscriber_insights`, `vidiq_user_channels` and `vidiq_get_channels_by_ids`. All nine appear in the tool list of vidIQ, a connector in the Claude marketplace for YouTube, Instagram and TikTok.